The Workload identity page of the Claude Console, at `platform.claude.com/keys/workload-identity`, is the starting point for federating an Azure managed identity with the Claude API. Click **Connect workload** there and pick the **Microsoft Entra** tile. A wizard then handles three jobs in sequence: it registers the federation issuer (Anthropic's record of your Entra tenant's issuer URL), creates a service account, and creates the federation rule that matches the claims in the Entra token. The values you would type into the wizard can also be sent to Anthropic's Admin API.